A support-tools engineer at a logistics company maintains an agent through Amazon Bedrock. A colleague asks her which revisions of that agent exist, and she wants to see them listed instead of piecing the history together from memory.

Anthropic's beta API reference for Amazon Bedrock has an endpoint for this purpose, called List Agent Versions. It is a GET request to this path:

```
GET /anthropic/v1/agents/{agent_id}/versions
```

The segment in braces, `agent_id`, is a path parameter, meaning a value placed directly in the URL. It identifies the agent whose versions are listed. She replaces `{agent_id}` with the identifier of her agent and keeps the rest of the path as written, including the `/anthropic/v1` prefix and the trailing `/versions`. The request then lists the versions of that agent, which answers her colleague's question.